A logistics company's platform engineer keeps the dispatch team's Claude Managed Agents agent in Terraform. She has connected an outside server that tracks shipments, and she now wants one place to say how the agent may use that server's tools, with one rule for all of them and exceptions for a few.

In the Anthropic Terraform provider, which is in public beta, that place is an `mcp_toolset` entry in the `tools` list of the `anthropic_beta_agent` resource. The entry configures the tools of one MCP server through three optional attributes. `mcp_server_name` names the server, `default_config` holds the default configuration for all of its tools, and `configs` is a list of per-tool overrides.

```terraform
tools = [{
  mcp_toolset = {
    mcp_server_name = "shipments"
    default_config  = { enabled = true }
    configs         = [{ name = "cancel_shipment", enabled = false }]
  }
}]
```

The server and tool names here are her own.